**Q: Now that Claude has planned my trip, I guess I have to retype every stop into my calendar by hand?**

Retyping isn't necessary, because Claude can create event entries directly in your calendar. As a follow-up in the conversation where you built the travel itinerary, send a prompt such as: "Add all activities from my itinerary to my Google Calendar with location details and event notes." That turns the itinerary's ideas into calendar events with realistic timing, and the prompt asks for each activity's location details and notes to be included in the entries.